**Q: How do I tell whether my Claude customer support agent hands conversations to humans at the right times?**

Track escalation efficiency. This metric captures Claude's ability to recognize that a query needs human intervention and to escalate it appropriately.

To measure it, compare the percentage of conversations that were correctly escalated with those that should have been escalated but weren't. That second group matters: a count of handoffs alone leaves out the conversations in which a customer needed a person and the agent never passed them along. The benchmark to aim for is an escalation accuracy of 95 percent or higher.